With Enterprise Frontier Safeguards (EFS) in place, turning on Cyber Verification Program access takes an extra check. That Anthropic program has access levels that an approved organization turns on for each linked AWS account or Google Cloud project where it uses Claude. Some platforms need different steps with EFS. Before changing anything under **Access on linked accounts** in the Verification Portal, read the guidance titled "Use the Cyber Verification Program with Enterprise Frontier Safeguards".